Every few months, a platform engineer rips out the workarounds he wrote to cover his AI model's weak spots, and he asks whether writing them was worthwhile. Ramp CTO Rahul Sengottuvelu described the same cycle in his Office Hours talk with Anthropic's Boris Cherny. Ramp, he said, came to realize that it should perhaps build for whatever model is coming next, or the one after that, rather than the current one.

His reason was repetition: the team ended up removing scaffolding "over and over again, because the model has just outgrown the harness," the harness being the system built around the model. Over time Ramp learned to step back and wait it out. Sengottuvelu attached a limit to this. Ramp is not perfect at it, he said, and it also needs to make the product work today "because otherwise we won't have a business."